To see which IP addresses are currently on its IP allowlist, an eligible Claude Enterprise or Claude Console organization includes the `admin-ip-allowlist-2026-10-22` beta header on this Admin API request:

```
GET /v1/organizations/ip_allowlist
```

Anthropic's changelog entry of Dec 9, 2026 gives this read of the current list as the way to start, and refers to the feature's docs for how it is done. The endpoint belongs to the IP Allowlist API, a beta that may change during the beta period.